**Zoom Virtual Agent article scopes**

Zoom Virtual Agent (ZVA) has five Knowledge Management endpoints for articles. The granular OAuth scopes reference in the oauth skill of the partner-built Zoom plugin (anthropics/knowledge-work-plugins) assigns them the scopes below. Each one is also listed with an `:admin` suffix, for example `zva:update:km_article:admin`.

```
Get articles     zva:read:list_km_articles
Get article      zva:read:km_article
Create article   zva:write:km_article
Update article   zva:update:km_article
Delete article   zva:delete:km_article
```